**Q: What are "landmines" on a competitive-brief battlecard?**

In the battlecard format of the competitive-brief skill from Anthropic's marketing plugin, landmines are questions, and they come in two kinds. "Landmines to Set" are questions to ask prospects early that highlight your advantages. The skill gives three templates:

- "How do you currently handle [area where competitor is weak]?"
- "How important is [capability you have that they lack]?"
- "Have you considered [risk that your product mitigates]?"

"Landmines to Defuse" run in the other direction. They are questions that competitors might encourage prospects to ask you, and the battlecard lists them with prepared responses.